**TypeScript counterpart to Python's `with` for a browser driver**

*In Python I wrap my browser driver in a `with` block. What do I write in TypeScript so cleanup happens even if the loop throws?*

Use `try`/`finally` and close the driver yourself. Anthropic's example of a manual loop for the beta browser toolset scopes the driver this way in Python:

```python
with MyBrowser(backend, url_policy=url_policy) as browser:
    ...
```

And this way in TypeScript:

```typescript
const browser = new MyBrowser(backend, { urlPolicy });
try {
  // agent loop
} finally {
  await browser.close();
}
```

`MyBrowser` is a subclass of `BetaAbstractBrowserToolset20260801`, `backend` is your wrapper around a browser automation library, and the URL policy is the check applied to `navigate`. Keep the entire loop inside the block, because a call after `close` raises `ToolsetUsageError`.